**Explaining and requesting a tool in the same reply**

Claude can describe its process and ask for a tool to be run within one assistant message. Both tool-requesting messages in the Python reminder example from Claude Academy's Vertex AI course looked this way: the first paired an explanation with a call to `add_duration_to_datetime`, and the second paired text with a call to `set_reminder`. The explanatory part is a text block, and the request for the tool call is a tool use block.